**Many quick requests, large inputs: which model ID to send**

A service that handles a steady stream of requests and has to answer each one quickly may still need room for very long prompts. On October 7, 2026, Anthropic released a model for that profile. It offered a context window of 1M tokens, up to 128k tokens of output, and adaptive thinking paired with the effort parameter, and Anthropic called it its most capable model tuned for high-volume, latency-sensitive work. That model is Claude Haiku 5.5, and requests select it with the ID `claude-haiku-5-5`.